A warehouse operations lead wants pickers to see low-stock warnings on their handheld scanners. Her idea currently lives in a chat thread, a spreadsheet tab, and two voice notes, and no engineer could start from any of them.

Anthropic's AI-native SDLC playbook on Claude Academy begins the software development process with a file called intent.md. It is a proto-spec, meaning an early specification written in Markdown before design starts. The person with the idea, called the originator, brainstorms with Claude and saves the result under that name. The file states what is wanted, why, and under which constraints, in the originator's own terms.

For the warehouse lead, the format solves three problems. Colleagues can read it, because it is human readable. Edits are tracked, because it is version controlled. The next stage of development can consume it immediately.